Tomás is putting a coding agent inside a desktop app for translators. His users never see a terminal, so questions like "may the agent run this?" must appear in the app's own dialog.

The TypeScript Agent SDK covers this with `canUseTool`, a custom permission function of type `CanUseTool`. It replaces the interactive permission prompt: the SDK calls it when the permission evaluation flow resolves to a prompt. Calls already approved by an allow rule or by the permission mode skip it.

```typescript
import type { CanUseTool } from "@anthropic-ai/claude-agent-sdk";

// showDialog is the app's own function
const canUseTool: CanUseTool = async (toolName, input) => {
  const approved = await showDialog(toolName, input);
  return approved
    ? { behavior: "allow" }
    : { behavior: "deny", message: "The user declined." };
};
```

The function resolves with a `PermissionResult`: either `allow`, or `deny` with a required `message`.